Claude Enterprise in AWS Marketplace is the full Claude Enterprise product, with seats and usage billed through Amazon Web Services (AWS). It comes with SSO (single sign-on), admin controls, and native integrations. Anthropic's webinar "Enterprise Transformation with Claude on AWS: Paths to Production" presents rolling it out as one of four ways that a company can run Claude on AWS.